Pending tool calls are not left open when a waiting subagent is stopped. Consider a child thread in a Claude Managed Agents (beta) multiagent session that holds two unanswered calls and is therefore in `requires_action`. Both calls end up with an error tool result reading `"Tool execution was interrupted before completion. Please retry."`, and what triggers this is a `user.interrupt` hitting the thread. The description covers ordinary child threads only, since a dynamic workflow run's threads follow the interrupt rules for workflows.